Tool use covers a gap that embedding-based Retrieval Augmented Generation (RAG) leaves in a Claude support chatbot. RAG retrieves relevant information that was converted into vectors, which is not sufficient for queries needing real-time information such as account balances or policy details. With tools, live data gets integrated into Claude's responses. Examples include looking up customer information, retrieving order details and canceling orders on behalf of the customer. Anthropic's recipe for this approach is at https://platform.claude.com/cookbook/tool-use-customer-service-agent.